**`ant auth login` sign-ins and the `anthropic` Ruby gem**

`ant auth login` is the `ant` CLI command that creates a sign-in profile, and the Anthropic Ruby SDK can use that profile as its credential when the client is built with `Anthropic::Client.new` and no arguments. There is one limit: through at least version 2.22.0 of the `anthropic` gem, the client never renews an `ant auth login` sign-in. Ruby code for Claude Managed Agents that authenticates this way should not count on the client to renew it.